**Code review: feature settings for an invoice categorizer built on Claude**

The JSON below is the application's own configuration, not a Claude API request. The team intends the categorizer to be a non-promptable offering on Claude Platform, which requires limits that the product enforces.

```json
{
  "customer_can_add_custom_instructions": true,
  "customer_can_select_tools": true,
  "connected_tools": ["category_lookup", "web_browser", "send_email"],
  "limits_enforced_on": ["web_app"],
  "entry_points": ["web_app", "partner_api"]
}
```

**Comment 1, the first two settings.** Both need to be removed as customer options. For non-promptable status we write all instructions ourselves. Customers can't add custom instructions, choose Claude's tools, or alter the system prompt, even through an opt-in toggle.

**Comment 2, `connected_tools`.** Uploaded invoices are files, and files can hold hidden instructions. So can any web page that the browser tool opens. This risk is called indirect prompt injection, and Anthropic's guidance on it applies here. Categorizing needs `category_lookup` and nothing else, so please connect only that.

**Comment 3, `limits_enforced_on` compared with `entry_points`.** The `partner_api` entry reaches Claude without passing through the limit. A limited web app paired with an unlimited API might leave the offering promptable. Apply the limit there too, and search for any other route that skips it.

**Comment 4, timing.** The author replied that the partner API work can't be scheduled soon. A gap that can't be fixed promptly means we treat the offering as promptable and follow the requirements for that class. Either prioritize the fix or reclassify.